**A while back our setup script excluded our project's `.env` from the Windows profile grant, and now sessions get refused the project folder. What went wrong, and how do we get out of it?**

That `.env` was recorded as a persistent exclusion, and in Anthropic Sandbox Runtime on Windows (alpha) those are meant as lasting choices for stores. A recorded exclusion is protected in every session, and no session can then use a directory above it as a write root, which is why your project directory is refused. A session's own `denyRead` or `credentials.files` paths should not be recorded this way. To recover, run the grant once more with the exclusion list you do want and `replaceExclusions: true` (`--replace-excludes` on the command line). The file can still be hidden per session through `denyRead`.